`role: "system"` messages can carry text instructions in the middle of a Claude API conversation. When such a message lies within the range summarized by on-demand compaction (beta `compact-2026-09-04`), its instructions stop applying as soon as the `compaction` block is adopted, that is, first sent at the front of the history. To restore them, add a new `role: "system"` message on that first adopting request, directly after its new `user` turn, and leave the message there from then on.